Changes at a small game studio sit for days because the one senior developer has to check everyone's code before it ships. The Powered by Claude directory lists several AI code review tools that he could compare. CodeRabbit delivers context-aware, automated code reviews and claims to cut review time and bugs in half. Ellipsis calls itself an AI software developer that reviews code, fixes bugs, tracks engineering productivity and automates workflows. Ellipsis claims installation in over 67,000 repositories and an average 20% increase in engineering velocity. Greptile is a code review and repository analysis tool that helps developers understand large codebases through intelligent code search and analysis. The figures for CodeRabbit and Ellipsis are the companies' own claims in their listings.